After inheriting a subtitle-translation service, an engineer finds a chart labeled "TTFT" and a request to lower it. Before touching anything, he needs to know what the chart times, because in Claude API latency work the abbreviation is used both ways.

TTFT, time to first token, can mean the first token of any kind, thinking included. Many people instead use it for the first output after thinking, which is more precisely called time to first visible output: the first text or the start of a tool call. When the model thinks first, the second figure can be many seconds later than the first.

The label can't settle the question, but the service's timing code or logs can. If the clock stops as soon as the response starts, the chart shows first-token time. If it stops at the first translated text, it shows time to first visible output.